Checking Claude Code usage in a Claude Enterprise organization under the HIPAA configuration can't be done through Claude Code usage analytics, which is off with no setting to restore it. Members can still get usage reports in the terminal by running `/usage`, `/stats`, or `/insights`. The Business Associate Agreement (BAA), which the configuration extends to Claude Code and Cowork sessions on a member's own computer, covers these three terminal reports.